An operations lead plans to move the company's telemetry to a new collector address at noon. Several engineers have hours-long tasks running on remote servers, and he wonders whether the rollout could interrupt them.

It could. When Claude Desktop launches and reaches the host of an SSH remote session, it can end a Claude Code engine that started before any of these managed configuration changes:

* turning off telemetry, traces, or a category of content capture
* changing the inference provider, the provider's address, or `otlpEndpoint`
* removing a host from `allowedEgressHosts`, or blocking more in `disabledBuiltinTools`

His change to `otlpEndpoint` is on that list. Ending the engine cuts short a running turn, Claude's work until it finishes responding, along with its commands. He can schedule the change for a quiet time or warn the engineers beforehand.